**The 24-hour and 6-hour caps on minute-level usage**

A minute-by-minute token usage report can cover no more than 24 hours in one request, well under the 31 days that `GET /v1/organizations/analytics/usage` allows in general. If the report is also grouped by claude.ai Project (`group_by[]=claude_project_id`) or by a tag, the longest range is 6 hours. Both caps on this beta Claude API endpoint apply when `time_bucket_width` is `1m`.

```
GET /v1/organizations/analytics/usage?starting_at=2026-04-01T00:00:00Z&ending_at=2026-04-01T06:00:00Z&time_bucket_width=1m&group_by[]=claude_project_id
```